Two subscribers can't both send their monthly Claude API credits into the same Claude Console organization from separate plans, and one plan can't split its credits between two organizations. Moving the credits elsewhere afterward is a support request, since there's no self-service way to change the destination. These limits come from the link between a Claude Max, Ultra, or Team plan and its Console organization, so pick the organization you intend to build in.